CMEK stands for a customer-managed key: an encryption key held in your own key management service and used to encrypt your data on Claude Platform. The alternative is the Anthropic-managed key, which Anthropic applies whenever you attach no key of your own. On a workspace that is already serving traffic, a customer-managed key can need up to a day to take effect, so schedule checks with that delay in mind. Attaching a key is permanent and turns off some features, which you should review first.